**Who decides between a 1099-NEC and a processor's 1099-K**

When a contractor was paid through PayPal or Stripe, a question arises at year end: does the business still issue a 1099-NEC, or is the processor's own 1099-K enough? Anthropic's Small Business plugin leaves that decision to the accountant and has Claude only raise the flag. The figure given for PayPal is USD 600 or more received in goods and services payments, and Stripe is described the same way, sending 1099-Ks to contractors above the threshold. Both statements come from the connector query guide of the plugin's tax-season-organizer skill.